Two different situations lead a Model Context Protocol (MCP) server to the same reply: a client calls a method that is simply unknown, or a client calls a method that depends on a server capability the server never advertised. Either way the server does not implement what was invoked, so the method is nonexistent or unavailable. MCP specification version 2026-07-28 assigns both situations the JSON-RPC code -32601, defined in the schema as `MethodNotFoundError`.